Hooks are an optional part of a plugin in Claude for Government, where a plugin is a package that changes how Claude works. The plugin's author sets each hook to run automatically at a defined point during a session. One example is a command that runs when a session starts. Hooks execute on the member's machine, and the **Runs code** marker in the upload preview warns administrators about plugins that can run code there.